The build-connector skill in Anthropic's Small Business plugin gives Claude three steps for finding a vendor's API. First, it WebFetches `docs.<vendor>.com` or `developer.<vendor>.com`. If neither resolves, it searches the vendor's support knowledge base for "API" and checks the business owner's account settings for an API key section, which proves an API exists even when undocumented. If there is still nothing, it looks at the vendor's community forum. The skill's discovery file notes that most modern SaaS has an API, even when the pricing page doesn't mention it.